To report a problem with Claude, the Claude API or the Console, a logged-in user starts a chat with Fin, Anthropic's AI support bot, in the support messenger. Two entry points lead there. One is the icon in the lower right corner of any Help Center page. The other is the menu behind the user's initials or name in the lower left corner of Claude or the Console, where the option is labeled "Get help." On that path, the chat begins with "Send us a message," followed by "Accept," a choice of issue, and any details requested.